Lena, a project coordinator, leaves each weekly sync with a page of half-sentences and initials. She then spends an hour working out who promised what and typing messages to remind them.

Among the agent ideas in the Agent SDK workshop (anthropics/agent-sdk-workshop), Meeting debrief covers both halves of that hour. It turns rough meeting notes into action items and follow-up emails.

Someone building it for Lena would use the `knowledge` and `schedule` tool categories together with the `summarizer` and `writer` sub-agents, which is the combination the workshop assigns to this idea. Meeting debrief is listed with the agents that run on the existing tool library, so it can be put together without first adding a tool.